`zoomSdk.postMessage` carries commands from a Zoom App's sidebar instance to its camera mode instance, the one that overlays content on the user's camera feed. The camera mode instance picks them up by listening for `onMessage`, and no `connect()` call is required. The Zoom plugin's guide in Anthropic's knowledge-work-plugins repository illustrates this with a name tag command.

```javascript
// Sidebar
zoomSdk.postMessage({ command: 'show-nametag', name: 'John' });

// Camera mode instance
zoomSdk.addEventListener('onMessage', (event) => {
  if (event.command === 'show-nametag') {
    document.getElementById('name').textContent = event.name;
  }
});
```